**Why did my whole Data retention save fail after I chose a Transcript bucket?**

*I changed a few things at once on an EFS workspace and none of them stuck.*

A likely cause is that Anthropic refused the bucket. On Claude Platform, when you save **Safety Case and Transcript storage** for a workspace on Enterprise Frontier Safeguards (EFS, beta), Anthropic checks whether the selected bucket is set up for Transcripts and Safety Cases. A refusal stops the whole save, so your other edits in that save don't go through either.

A different problem has a different remedy: if the Data retention page doesn't show **Safety Case and Transcript storage** at all while the **Enterprise Frontier Safeguards** card is selected, contact your Anthropic account team.